A coworker sent the new hire at a crowdfunding platform a settings file over chat, full of overrides from some other cluster. The new hire has to connect Claude to a campaigns MCP server and would rather begin from a clean, complete set of defaults.

For MCP tunnels on Claude Platform, which are in research preview, the Anthropic Helm chart is published in an OCI registry. Helm can print the chart's default values straight into a file:

```bash
helm show values \
  oci://us-docker.pkg.dev/anthropic-public-registry/charts/mcp-tunnel \
  --version 2.1.0 > values.yaml
```

The resulting `values.yaml` holds the defaults for chart version 2.1.0. In a programmatic-access install, the next step is to edit it, filling in the `api.wif.*` keys and adding a route for each upstream MCP server. The edited file is then passed to `helm template` and `helm install` with `-f values.yaml`.